**Diagnosing a silent app tool failure in an MCP App**

The app renders, no exception appears, and still Claude never touches the tool registered in its UI. Start with timing: was the change requested in the message that opened the app? Next, confirm that `inputSchema` is a schema library object rather than a plain object. Then check the app tool limits and whether Claude can reach the view, which must come from a remote connector and be loaded. If none of these applies, the organization or conversation may lack app tools, so the MCP App should keep working without them.